A Claude Code mod that fails validation with `a name bound to a function expression, outside the hook's own file` is passing the mods API, `$`, from a hook to an arrow function imported from a different file in the mod. The fix is to rewrite that helper as a declaration using the `function` keyword in the file that exports it:

```javascript
export function loadNotes($) { ... }
```

Sharing `$` with imported functions needs Claude Code v2.1.299 or newer, so check `claude --version` as well.